**Trace linking when the Anthropic SDK isn't in the picture**

*Legacy Java service, hand-rolled HTTP layer, no Anthropic SDK. How do Claude API spans get attached to our OpenTelemetry traces?*

Inject the trace context yourself. With raw HTTP or another client, you connect Claude API spans to your traces by writing the active span's trace context into the headers of the outgoing request. The W3C trace context propagator does it in one statement:

```java
W3CTraceContextPropagator.getInstance().inject(Context.current(), requestBuilder, HttpRequest.Builder::header);
```

The three arguments are the context to read from (`Context.current()`, which holds the active span), the object that receives the headers (`requestBuilder`), and the method that sets each header (`HttpRequest.Builder::header`). Run it while the span you want linked is the active one, before the request goes out.